**An MCP server that exists only on one machine**

Last week Ingrid, a QA engineer, connected an MCP server to Claude Code with `claude mcp add` and no scope option. It works in her terminal, but her cloud sessions at claude.ai/code show no trace of it.

At the default local scope, and at the user scope, that command writes to `~/.claude.json` on her machine. A Claude Code cloud session starts from a fresh clone of the repository and doesn't have that file.

Ingrid adds the server again at project scope, running the command from the repository root:

```bash
claude mcp add --scope project
```

This writes the repo's `.mcp.json`, which she commits. The server is then available if the session started with one repository and none was added since, except in Claude Tag sessions, cloud threads in a project, PR Steward sessions and Approvals classifier runs.